**First render and revision compared in `k12-lesson-plan-creation`**

On the Word path of the `k12-lesson-plan-creation` skill in anthropics/k12-teacher-skills, a teacher's materials are editable Word files generated from `lesson.json`. The skill instructs Claude on two occasions for rendering: the first delivery and any later revision.

**What they share.** Both use one command, which renders every Word document into the output directory `$OUTPUT_DIR`:

```bash
bash scripts/render_all.sh lesson.json "$OUTPUT_DIR"
```

Corrections also have a single destination. Should the script error, Claude repairs `lesson.json` and reruns it, and the skill notes that malformed JSON is almost always what went wrong.

**The first render.** Claude runs the command in the same turn and renders straight into `$OUTPUT_DIR`. Whatever the script writes is left in place, including the working files that the teacher does not see.

**A revision.** The changes from the skill's step 5d are made in `lesson.json`, and the identical command is run again. Every document re-renders, and the skill calls this instant. Editing a generated document directly is never allowed.

**How the two connect.** Revision turns re-render from the working files that an earlier run left in `$OUTPUT_DIR`. That dependency is the skill's reason for leaving the script's output untouched after rendering, although only the Word documents are shown to the teacher.